Devon's project-tracking assistant, built on the Claude API, already uses hosted tools from one company. Adding a second company's tools looked like a copy-and-paste job, so Devon reused the first setup notes and is now unsure whether they apply.

Both companies run remote MCP servers, which give remote access to services and tools through the MCP protocol and are reached with the Anthropic MCP connector API. The connection instructions are server-specific, though. Each company that deploys a server provides the instructions for it, so notes written for the first server are not the reference for the second.

Devon should go to the second company's own material. The sequence is to review the documentation for that particular server, make sure the authentication credentials it needs are in hand, and then follow the connection instructions that company supplies.